`event.incomplete` marks a content block that was cut off, on the `content_block_stop` event of `client.beta.messages.stream()` in the Anthropic Python SDK. A response can stop mid-block when `resumption` is enabled together with the `resumption-2026-10-08` beta. For that block the flag is `True`, and `event.content_block` is an `incomplete_*` block such as `incomplete_tool_use`. On the message, the block sits in `incomplete_content` and not in `content`.

```python
for event in stream:
    if event.type == "content_block_stop" and event.incomplete:
        print("cut off:", event.content_block)
```